**Q: Checking something: in `k12-lesson-plan-creation`, a math figure headed for a Claude Doc should be a PNG even though the canvas version is SVG. Have I got that right?**

You have. According to the skill's `rendering/claude-artifact.md` in anthropics/k12-teacher-skills, the two destinations take different formats. On a Design artboard, which is one printed page on the lesson's canvas, the figure goes in as an `<svg>` element. A Claude Doc takes an uploaded picture rather than pasted SVG, and an uploaded SVG drops out of the Doc's Word and PDF exports, so Claude saves a PNG for it. When matplotlib is available, one script writes both files:

```python
fig.savefig("figure.svg")
fig.savefig("figure.png")
```